**Chat, Calendar and Email integrations of the HR Plugin**

Anthropic's HR Plugin README lists three categories of MCP integration for communication, each with example tools. Chat, with Slack and Teams as examples, enables team announcements and candidate coordination. Calendar, with Google Calendar and Microsoft 365, enables interview scheduling and the onboarding calendar. Email, with Gmail and Microsoft 365, enables offer letters and candidate communications. Microsoft 365 appears under both Calendar and Email.